**Q: We're winding down Claude Ship. Can I disable the agents in any order, or does it matter?**

The order matters. Claude Ship's three GitHub pull request agents should be turned off in this sequence:

1. Claude Approvals, the check that applies your approval policy
2. PR Steward, the agent that pushes fixes
3. Code Review, the agent that posts findings

Approvals has to go before Code Review because a policy can start billed reviews where Code Review is off. If you disabled Code Review first and left Approvals on, your organization could still be charged for reviews.

Two things aren't covered by shortcuts. Turning off usage credits doesn't stop an agent that's on, and the `/ship` and `/steward` commands stay on after the agents are off.